**How to audit a workstation before running `ant` against Google Cloud**

Developers who have used the `ant` CLI with other Anthropic credentials should inspect their shell before pointing it at Claude Models on Google Cloud (Anthropic managed). A leftover credential can be used instead of the Google Cloud settings.

**Step 1: List what is set.**

```bash
env | grep ANTHROPIC
```

**Step 2: Remove competing credentials.** Make sure no API key or authentication token is set. Then clear the configuration profile variable and Anthropic's five federation variables:

```bash
unset ANTHROPIC_PROFILE
unset ANTHROPIC_FEDERATION_RULE_ID ANTHROPIC_ORGANIZATION_ID \
  ANTHROPIC_SERVICE_ACCOUNT_ID ANTHROPIC_IDENTITY_TOKEN \
  ANTHROPIC_IDENTITY_TOKEN_FILE
```

Clear all five. With only some of them set, the CLI stops with an error. A profile can also arrive through the `--profile` flag, so check aliases and wrapper scripts. Naming a profile that doesn't exist is another way to make the CLI stop.

**Step 3: Establish Google credentials.** For local development, create Application Default Credentials (ADC), which is where `ant` gets its token for this offering:

```bash
gcloud auth application-default login
```

**Step 4: Test ADC on its own.**

```bash
gcloud auth application-default print-access-token
```

A printed token shows that ADC is working.

**Step 5: Read the first run's output.** When more than one credential is set, `ant` prints a note that names the credential it uses. Seeing that note means that a competing credential is still set, so go back to step 2.